Amara's real project involves a floppy, several-part protein with no structure showing it bound to a partner. Her practice run on a tidy public example went smoothly, and she asks whether her own protein will behave the same way.

The practice target in the binder-gauntlet skill (anthropics/life-sciences) is the IgV domain of human PD-L1, a single rigid domain with many public structures. Its sample README lists what this sample does not cover: a multi-domain or flexible target, a target with no complex structure to argue a binding site from, a membrane-proximal or glycan-shielded face, and a target the structure predictors have rarely seen. According to the README, "All of those are harder, and most real targets are at least one of them." Amara's protein falls under the first two headings, so she should expect a harder problem than the sample gave her.